**Q: I've heard that a dynamic workflow in Claude Code can launch a huge number of agents, so I should test on a small piece first. True?**

That's right. Dynamic workflows, the Claude Code feature for orchestrating agents (in research preview as of the June 30, 2026 article "Loop engineering: Getting started with loops"), are able to spawn agents by the hundreds. For that reason the article's advice is to pilot ahead of any large run. Take a smaller slice of the work, run the workflow on it, and gauge how much usage it consumes before you point it at the whole job.